A data engineer keeps adding instructions to his Claude Code setup, hoping that more text will make it better at a hard refactoring problem. He wonders whether he is adjusting the right thing.

Anthropic's June 18, 2026 article on steering Claude Code separates two kinds of control. The seven instruction methods (CLAUDE.md files, rules, skills, subagents, hooks, output styles, and system-prompt appends) influence Claude's behavior, and each one trades context cost against authority. Two separate dials, the model and the effort level a person chooses, control how capable Claude is and how hard it works.

So if he wants Claude to follow his conventions, an instruction method is the place to look. If he wants more capability, he should look at the model he has chosen, and if he wants Claude to work harder, at the effort level.